**How to produce a status update with the Product Management plugin**

These steps use stakeholder-update, a skill in Anthropic's Product Management plugin that writes an update tailored to audience and cadence. The plugin lives in the anthropics/knowledge-work-plugins repository on GitHub.

**Install the plugin.**

```
claude plugin marketplace add anthropics/knowledge-work-plugins
claude plugin install product-management@knowledge-work-plugins
```

**Run the command.** Type `/stakeholder-update` followed by the update type and audience. The skill directs Claude through five steps, and the first two are settling the type and then the audience. Pulling context, generating the update, and reviewing and delivering it follow in that order.

**Let connected tools supply context.** Claude is instructed to draw on whichever of four tool categories is connected. A project tracker yields roadmap and milestone status, items completed since the last update, at-risk or blocked items, and sprint progress. Chat is searched for team discussions, blockers and decisions made asynchronously. Meeting transcription provides notes, decisions and action items. A knowledge base is searched for meeting notes, decision documents and design reviews.

**Answer four questions if nothing is connected.** In that case the skill has Claude ask you what was accomplished since the last update, what the current blockers or risks are, which key decisions were made or are needed, and what is coming next.

**Refine and send.** Once the draft exists, Claude is told to ask whether you want a different tone, detail level or emphasis, and to offer formatting for email, a chat post, a doc or slides. It offers to draft the message for sending only if a chat tool is connected.